Fast mode and batch mode in Zoom Scribe, Zoom's file transcription product, suit different workloads according to the Scribe troubleshooting guide in the partner-built Zoom plugin (anthropics/knowledge-work-plugins). Fast mode, which processes synchronously, is advised for smaller, interactive files. Batch mode is advised for large uploads or longer media, where waiting synchronously through the web UI is brittle. For hosted UIs, the guide advises wrapping fast mode in an async request/polling flow instead of holding the browser open for the entire upstream response.